A team lead preparing a reading list for colleagues wanted a published account of how a software company runs AI agents alongside its staff, and she needed to know where it fit among related pieces. One such account is "Agents you can coach: how Asana builds human-agent teams with Claude," published on claude.com on September 29, 2026, by Aleksandra Todorova and Kristen Swanson. It draws on a conversation with Arnab Bose, Asana's Chief Product Officer. The article is the third post in Anthropic's series on building human-agent teams. To read the series in order, she would begin with the first post, on what Anthropic learned working with multiplayer AI, continue to the second, on how Slack turns workplace conversation into the context agents need, and finish with the Asana piece.